**Does Anthropic have separate regulatory contact routes for Claude users in Europe, the UK or Australia, or does everything go through normal support?**

Each of the EU, the UK and Australia has its own route, explained in a dedicated article:

- **EU:** "Designated point of contact for users in the EU" explains how to find the single point of contact under the DSA.
- **UK:** "Report a concern" covers reporting non-compliance with UK OSA duties. That includes illegal content safety duties, content reporting obligations, freedom of expression and privacy, and Anthropic's use of proactive technology in breach of its Terms of Service.
- **Australia:** "Report a Concern: Australian DIS Standard compliance" explains how to report non-compliance with the DIS Standard and describes the role and functions of the eSafety Commissioner.